Which allowance does someone get when they sit on two teams? Hana, a hospital network's IT administrator, faces this with a data analyst who belongs to both the Research group and the Finance group. Each group has a different per-user monthly spend limit in the organization's Claude Enterprise plan, which is billed by usage. She has considered pulling him out of one group just to make the outcome predictable.

She can leave the memberships alone. The Multi-group spend limit setting, found under Spending defaults, controls whether the higher or the lower limit applies when a member belongs to multiple groups with different limits. Hana chooses the one she wants there.

Two other rules still hold. If the analyst has an individual limit, it overrides any group limit, whichever is higher. The org-wide limit remains the hard ceiling.